Tomás publishes a small Ruby library and also runs a web app. His repositories hold more than plain Ruby source: there are task files, a gem specification, a server startup file and HTML templates with embedded Ruby. Before adding code intelligence to Claude Code, he wants to know whether those files are covered or only the ordinary ones.

The Ruby LSP plugin for Claude Code, which integrates the Ruby Language Server, supports five file extensions: `.rb`, `.rake`, `.gemspec`, `.ru` and `.erb`. Tomás can compare that list with his folders. His library code ends in `.rb`, his tasks in `.rake`, his gem specification in `.gemspec`, his startup file in `.ru`, and his templates in `.erb`, so every one of them is on the plugin's supported list.